**Receiving PCM audio from a Zoom meeting on Windows**

Getting raw PCM audio out of a Zoom meeting uses callbacks distinct from the video ones. In the Windows Meeting SDK, as the partner-built Zoom plugin's capture guide shows, the app needs an audio helper and a delegate object. `GetAudioRawdataHelper()` returns the helper as an `IZoomSDKAudioRawDataHelper*`, and `audioHelper->subscribe(audioDelegate)` starts the subscription. The delegate is an instance of the app's own class deriving from `IZoomSDKAudioRawDataDelegate`.

```cpp
class ZoomAudioRawDataDelegate : public IZoomSDKAudioRawDataDelegate {
public:
    void onOneWayAudioRawDataReceived(AudioRawData* data_, uint32_t node_id) override {
        // Process individual participant's audio
    }
    void onMixedAudioRawDataReceived(AudioRawData* data_) override {
        SavePCMData(data_);
    }
};

IZoomSDKAudioRawDataHelper* audioHelper = GetAudioRawdataHelper();
ZoomAudioRawDataDelegate* audioDelegate = new ZoomAudioRawDataDelegate();
audioHelper->subscribe(audioDelegate);
```